**Q: I fire off lots of throwaway queries with the TypeScript Agent SDK. If I turn off session persistence, nothing at all gets written to disk, correct?**

Only partly correct. Setting `persistSession` to `false` makes Claude Code skip writing a transcript to disk, but some session files are still saved to disk even then. The option defaults to `true`.

```typescript
import { query } from "@anthropic-ai/claude-agent-sdk";

for await (const message of query({
  prompt: "Hello",
  options: { persistSession: false },
})) {
  console.log(message);
}
```

The trade-off is that without a transcript you can't resume the session later. That suits one-off queries you will never return to. For any session you might pick up again with the `resume` option, leave `persistSession` at its default of `true`.